The dot. plugin for Claude exposes three tools: `create_review_link`, `list_projects` and `get_feedback`. They match the requests its Claude marketplace listing describes. A user can have Claude make a shareable review link for collecting pinned comments, show the user's projects, or check the feedback that has come in. The listing notes that checking feedback and listing projects can be done without leaving the conversation with Claude.